**We're upgrading from `claude-opus-4-5-20251101` to `claude-opus-4-6`. Do we need to redesign our whole stream-recovery module?**

No, one step changes. Both model generations use capture-and-resume: save the content received before the error, send a continuation request, then stream the remainder. The difference is how the continuation request is built. For Claude 4.5 and earlier, the partial response goes in as the beginning of a new assistant message. For Claude 4.6 and later, it goes into a user message together with an instruction to continue, for example "Your previous response was interrupted and ended with [previous_response]. Continue from where you left off." Your capture and resume logic can stay. Keep in mind that streams using structured outputs or strict tools should not be continued; discard their partial output and resend.